**Environments submenu (Claude Desktop, Code tab, centered prompt box)**

The **Environments** submenu lists saved environments, the entries that record where Claude Code runs, together with the **New environment** option. It applies when the Code tab's prompt box is in the middle of the window, and it sits in the folder menu, the first control under the box. The submenu appears only after you've started a session, so start one in any folder first. When creating a local or SSH environment, select **Open a folder** if you see it, choose your project folder, then open the folder menu again.